**Shared comment loading on the Security posture page**

Comment loading on the Security posture page in claude.ai covers all of an organization's attestation comments together. If one stored comment cannot be loaded, every member gets "This attestation may have a comment that couldn't be loaded." The page gives no indication of which comment is responsible, and a reload might not end the message. The same message can also come from a load that failed only for you; then a reload can end it, and another member might load the page without it.